`skillScanningEnabled`, the Claude Desktop on 3P (third-party mode) key that has scanned user-created and uploaded skills and plugins since version 3.1623.0, can report its results to the organization's collector. This happens when `otlpEndpoint` is set and `otlpDesktopLogLevel` is not `off`. The collector then gets one record for each finished scan. A record holds the name, a scan id, the verdict and the model's summary, and that summary may quote the files.